**Where an MCP request states its version**

Mei is writing a client that queries a museum's collection server over HTTP with the Model Context Protocol (MCP). She planned to state the protocol version on the first call only and let the server remember it for later calls.

MCP revision `2026-07-28` works differently. Every request declares the protocol version it uses in its `_meta` field, which holds per-request metadata. There is no negotiation handshake in this revision, and the server accepts or rejects each request independently, so a version sent on an earlier call does not cover a later one.

Because Mei's transport is HTTP, the version goes in a second place as well, the `MCP-Protocol-Version` header. The header comes in addition to `_meta` and does not replace it. She changes her request builder so that every outgoing call sets both.